# Annotated call: narrowing a Claude Tag allow entry to one path prefix (Python SDK)

This call uses the Claude Tag API (beta, Claude Enterprise organizations only) in an Anthropic-hosted environment. The existing allow entry names `reports.example.com` and was created with default methods.

```python
import anthropic

client = anthropic.Anthropic()

domain = client.beta.organization.claude_tag.bundles.domains.update(
    "apr_01Tk7mWb4XcQ9dF2yLs8Vn3e",
    bundle_id="capp_011CZkZjLP1cWxj5EtMmdgbq",
    match={"path_patterns": ["^/exports/"]},
)

print(domain.action.type)
```

**The pattern.** Items in `path_patterns` are RE2 regular expressions tested against the decoded path. The query string is excluded, so `?format=csv` can't be matched. The `^` anchors the match at the start: `/exports/may` fits, while `/exports` alone doesn't. An unanchored `/exports` would also fit `/exports-old` and `/admin/exports/all`.

**The omitted fields.** They keep their values, so the methods stay `GET`, `HEAD` and `OPTIONS`.

**Requests outside the entry.** Ordinarily, a request that no domain entry or Bundle credential matches falls to the environment's network access setting and passes only if that setting allows it. That fallback is gone for this host. Once an allow entry at any precedence level limits a host to some methods or paths, unmatched requests to it are refused. `GET /status` is refused, and so is a `POST`, unless another allow entry or a credential matches it. Entries for `*` and entries limited only by port don't trigger this refusal.

**Decryption.** Agent Proxy, which applies the entries, decrypts requests to an allow entry's hosts. A tool that presents a client certificate or pins the server's certificate can fail on `reports.example.com`. For some Anthropic and GitHub hosts, such as `ghcr.io`, the proxy also strips an `Authorization` header that Claude set itself.